Prompt ordering matters for Claude API prompt caching: content that never changes belongs at the start, and content that varies belongs after it. The cache works on a prefix, so fixed material at the front is what later calls can read back. Rearranging a prompt this way still changes what the model sees. For that reason the reordered version has to be run against an eval, a set of test tasks that scores output quality, before it is accepted.